Claude Haiku 5.5 has two sets of token prices, and the length of the prompt decides which set a request pays. The dividing line is 100,000 tokens: prompts over that figure pay the higher set. Prompt length means every input token in the request, so cache reads and cache writes count along with uncached input. In the Batch API, for example, Claude Haiku 5.5 input costs $0.05 per million tokens for prompts up to 100,000 tokens and $0.25 per million tokens for prompts over 100,000 tokens.